A performance marketer is building a testimonial-style ad out of three segments with the same speaker. He likes cleaner sound and considers swapping his usual video model for Sora 2 on all such ads.

The QuickDesign skill in anthropics/claude-plugins-community advises against that swap. It says Sora 2 Image-to-Video (`sora2-i2v`) should not be a default substitute for Seedance R2V (Seedance 2.0 reference-to-video) on multi-segment UGC, the user-generated-content style of ad. Sora 2 generates a fresh voice on every call, so the speaker's voice character drifts across the cuts.

According to the skill, the `--reference-audio` option of Seedance R2V is currently the only way to lock voice character across multiple segments. For a three-segment ad with one consistent speaker, the marketer should stay on Seedance R2V and use that flag.